A front-end developer notices that a third-party app is rendering inside her Claude chat and is curious how outside HTML can run there in a controlled way.

The app is the in-chat view of an interactive connector, a Claude connector that displays a live interface within the conversation. Several mechanisms secure it. In-chat views run in sandboxed iframes, which are isolated embedded frames, with strict Content Security Policies. All communication between the interface and Claude uses auditable JSON-RPC messaging. Servers must predeclare which external domains they need, and the host can review HTML content before rendering it.

For her own planning, this means that if she builds a connector whose view loads something from an external domain, her server has to declare that domain in advance, and her interface talks to Claude through JSON-RPC messages.